**Where does the application link from my vendor actually take me? Is it a form on the vendor's own site?**

No, the link opens Anthropic's Verification Portal, which is the site Anthropic runs for applying to its programs. If your company uses Claude inside a software vendor's product, such as a coding assistant, and the vendor asks you to apply for zero data retention or Enterprise Frontier Safeguards (EFS, in beta), the vendor hands you the link and you arrive at the portal through it. The wording there differs from what you might expect: the portal refers to your vendor as a "platform" or a "partner". When you read either term during the application, it means the company whose product you use Claude through.